**What's the shortest way to print Claude's reply live in Python?**

*Total beginner. My script waits for the whole answer before it prints anything. How do I make the words appear as they're generated?*

Use the streaming helper in the Anthropic Python SDK. Open `client.messages.stream()` in a `with` block and loop over `stream.text_stream`, which yields the text pieces as they come in:

```python
import anthropic

client = anthropic.Anthropic()

with client.messages.stream(
    model="claude-opus-5-6",
    messages=[{"role": "user", "content": "Hello"}],
    max_tokens=256,
) as stream:
    for text in stream.text_stream:
        print(text, end="", flush=True)
```

The example sends "Hello" to `claude-opus-5-6` with `max_tokens` set to 256. Passing `end=""` keeps the pieces from being split by newlines, and `flush=True` pushes each one to the terminal immediately.